**Handling Claude's request to move down a list**

A developer is writing the executor for an agent that reviews long order lists in a restaurant's desktop point-of-sale program. Clicking works already. Next he needs to recognize when Claude wants to see rows further down, and how far to move.

With the computer use toolset (`computer_toolset_20260801`) on the Claude API, that request comes as a `tool_use` block for the `scroll` member tool:

```json
{
  "type": "tool_use",
  "id": "toolu_01Yc5h8UmZ2xNv4qA7bP9fRd",
  "name": "scroll",
  "toolset_name": "computer",
  "input": {
    "coordinate": [500, 400],
    "scroll_direction": "down",
    "scroll_amount": 3
  }
}
```

The pair `"toolset_name": "computer"` and `"name": "scroll"` tells the executor which handler to run. This input means three clicks of the scroll wheel downward at position `[500, 400]`, measured in screenshot pixels. `scroll_amount` counts wheel clicks, not pixels. When `coordinate` is omitted, the scroll happens at the current cursor position.